# Speed, quality and price: reading three Claude API changes from spring 2026

A platform change can improve latency, output quality or cost, and it rarely improves all three in the same way. Three Claude API releases from March and April 2026 show how to tell which one a feature addresses.

**A latency feature.** On March 16, 2026, extended thinking gained a `display` field. Setting `thinking.display: "omitted"` left the thinking content out of the response so that streaming was faster. Each thinking block arrived with an empty `thinking` field, while its `signature` was preserved so that multi-turn conversations kept their continuity. Billing was unchanged, so this setting was not a way to save money.

**A quality-for-price feature.** The advisor tool launched in beta on April 9, 2026. It paired two models with different jobs. The executor was the faster model, and the advisor was a higher-intelligence model that gave strategic guidance in the middle of generation. Most tokens were produced at executor-model rates, yet long-horizon agentic workloads came close to the quality of the advisor working solo. Requests needed the `advisor-tool-2026-03-01` beta header.

**A capacity feature at standard pricing.** The 1M token context window left beta for Claude Opus 4.6 and Claude Sonnet 4.6 on March 13, 2026. On those two models it came at standard pricing, and requests over 200k tokens worked automatically without any beta header. The change did not extend to Claude Sonnet 4.5 or Claude Sonnet 4, where the 1M window was still in beta on that date.

A team whose users waited on streamed thinking text therefore had a use for `display`. A team that wanted near-advisor quality on long agent runs at mostly executor rates had a use for the advisor tool.